# Questions and answers: typing at the Claude Code prompt

**If I press `Enter` while Claude is working, do I cut off the turn?**
No. Claude Code puts the message in a queue, and the queued entries stay listed in the conversation until they are sent.

**Can commands be queued as well?**
Most can, and so can shell commands prefixed with `!`. The exceptions are commands that Claude Code runs the moment you send them, `/status` being one example.

**Why is my message gray?**
Gray marks a message that Claude has not begun to answer. Both sent and queued messages look this way until Claude starts responding to them.

**I queued a message with code selected in my IDE, then selected something else. Which selection is used?**
The earlier one. A message queued with a selection from a connected IDE keeps what was selected when you pressed `Enter`.

**I pasted a line and the prompt switched modes. What happened?**
The pasted text began with `!` and the prompt was empty, so Claude Code entered shell mode, where input runs directly as a shell command. Pasting matches typing in this respect. To get out, press `Escape`, `Backspace` or `Ctrl+U` while the prompt is empty.

**My `!` command is asking "Are you sure?" How do I answer it?**
You can't: a running shell mode command in the Claude Code CLI accepts no typing from you. It might proceed with its default answer, which can be yes, and a password prompt might continue with an empty password. Run anything that needs a password or a confirmation in a separate terminal.